Claude Code is Anthropic's coding product for delegating software work to Claude. The tasks a user can hand it range from a single bug fix or a test up to a migration that takes several days. The user decides what permissions Claude Code has. While the work proceeds, the user steers it and reviews the results from any of five places: the desktop, the terminal, an IDE (integrated development environment), Slack or the web.